**Q: We rely on metadata discovery rather than hand-configured endpoints. When the MCP Inspector revokes a grant, how does it decide where to send the request?**

The MCP Inspector uses the authorization-server metadata that the OAuth flow stored, and that includes metadata obtained from discovery, so your setup is covered. Revocation follows RFC 7009 and happens when you clear OAuth state in the web client or TUI, unless the server's **Revoke tokens on clear** setting is off.

There is one condition. A grant is revoked only where the revocation endpoint can be shown to belong to the issuer, meaning the authorization server that minted the grant. A token bound to a different issuer is cleared without revocation and reported as such.